**Claude Code 2.1.286 Compared with Earlier Behavior**

Claude Code is Anthropic's agentic coding tool. The table sets the behavior that version 2.1.286 replaced beside the behavior it introduced.

| Area | Earlier | In 2.1.286 |
|---|---|---|
| Viewing a hook in `/hooks` | Three presses of Enter | One Enter, from a single list of configured hooks grouped by event |
| Output style picker | Opened on Default | Opens on the current style |
| Theme picker | Pushed the preview off screen | A scrolling list that fits the terminal |
| Number keys in either picker | Picked a style or a theme | No longer pick one |
| Shell command at its timeout under `--bare` | Moved to the background | Stops |
| Remove worktree in `/exit` | On Windows, servers and shells that Claude Code started in the worktree could keep the folder from being deleted | Removal runs after Claude Code stops them |

Two of the release's changes narrow what Claude Code will load or install.

The `--bare` flag changed in more ways than the timeout rule. A session started with it connects only the MCP servers named on the command line. It sends the model no system reminders, and it starts no background tasks.

Plugin installation became stricter about where packages come from. Claude Code refuses an npm source if it is a git repository or a folder. When a plugin has dependencies, they are installed from registry packages and from nowhere else.